Why might the response returned by a server-tool loop hold only the end of Claude's work? On the Claude Messages API, the earlier parts of the turn arrived in previous responses, which stopped when the server-side sampling loop reached its iteration limit. Those responses carry the stop reason `pause_turn`. Retain each of them alongside the last response to present the complete turn or to go on with the conversation. In Python, one line inside the loop can collect them.

```python
if response.stop_reason == "pause_turn":
    paused_responses.append(response)
    messages.append({"role": "assistant", "content": response.content})
```